A software tester named Wen is reviewing a tutorial before her team borrows from it. She doubts that a dozen sample expense claims can exercise a set of approval rules, and she wants to know which cases they cover.

The tutorial is the Gate expense-approver example in Anthropic's Claude Managed Agents cookbooks, where an agent classifies receipts against a sample policy, `policy.yaml`. The twelve receipts in `inbox/receipts.jsonl` are designed to hit every branch of that policy. A handful should auto-approve cleanly. One has no receipt image where the policy demands one, a couple fall in the manager-approval band, and two are over the threshold. There is also one travel charge, which always escalates regardless of amount, and one receipt whose category is deliberately ambiguous.

Wen can use those six kinds of case as a checklist, matching each against the agent's decisions after a run.